A role that serves a single customer on Claude Platform on AWS should be able to act in that customer's workspace and no other. How many IAM statements this takes depends on how the role authenticates. With SigV4 alone, one is enough:

```json
{
  "Effect": "Allow",
  "Action": "aws-external-anthropic:*",
  "Resource": "arn:aws:aws-external-anthropic:us-west-2:123456789012:workspace/wrkspc_01AbCdEf23GhIj"
}
```

If the role presents an API key, a second statement joins it:

```json
{
  "Effect": "Allow",
  "Action": "aws-external-anthropic:CallWithBearerToken",
  "Resource": "*"
}
```

Together, the workspace-scoped wildcard and the optional API key grant are called the per-customer workspace isolation policy.